Seconds per completed task is the measure for comparing candidate Claude models on latency. It is taken on the eval, the scored set of test tasks for the workload. Output tokens per task should be reported beside the seconds. Model-level speed figures are not enough on the Claude API, because a model with faster output can lose its lead by writing more tokens or taking more calls.